Kwame, a backend developer, stores a short design document and two API notes in a Claude project. Having built search-backed chatbots himself, he would like to force Claude to use retrieval on this small project, and he would also like the option to block it on a larger one.

Retrieval augmented generation (RAG) for Claude projects is not something he toggles. Claude decides when to activate it automatically, based on the size of the project knowledge. Whenever possible, a project uses in-context processing for optimal performance, so his three small files are handled in context. RAG, in which Claude searches the documents and retrieves only the relevant parts, starts once the knowledge approaches or exceeds the context window limit. What determines the mode is how much content Kwame keeps in each project. RAG for projects is available on Pro, Max, Ultra, Team, and Enterprise plans.